The investment-banking plugin of Anthropic's Claude for Financial Services supports deal execution with four skills whose slash commands match their names:

- buyer-list (`/buyer-list`): the strategic and financial buyer universe.
- merger-model (`/merger-model`): accretion/dilution M&A analysis.
- process-letter (`/process-letter`): bid instructions and process correspondence.
- deal-tracker (`/deal-tracker`): tracks live deals, milestones and action items.

The repository notes that its agents do not execute transactions and that every output is staged for human sign-off.